On his company laptop, Marcus tries to start a new Claude Code plugin. The command stops with a message, and no new files appear in the folder he expected.

`claude plugin init` exits `1` without writing when it can't scaffold safely, and its message names the reason. Three causes are common:

* The `--with` value is unknown. Valid ones are `skills`, `agents`, `hooks`, `mcp`, `lsp`, `output-style`, and `channel`.
* A scaffold already exists at the target and `--force` wasn't passed.
* A managed marketplace allowlist lacks the `skills-dir` source, or a blocklist names it.

Marcus sees `Plugins from ~/.claude/skills/ are blocked by your organization's managed settings`, which is the message for the third cause. The first two he could correct on the command line, but this block comes from his organization's managed settings.